When several specialized agents should each examine one task independently and simultaneously, each from its own angle, Anthropic's "Building Effective AI Agents" guide has a pattern for it. Combining the agents' outputs afterward is common but optional, which is the feature the guide notes when it says the approach resembles the fan-out/fan-in cloud design pattern. The guide covers it under parallel workflows and calls it the concurrent orchestration pattern.